Nadia builds onboarding automation for a software startup. When someone joins the support team, they should be given that team's standing in Zoom; when they move on, it should be taken away. Her manager also wants to see who holds it today.

The Zoom Accounts API manages role membership under `/roles/{roleId}/members`. The Zoom plugin for Claude, in Anthropic's `knowledge-work-plugins` repository, lists three operations for it in its Accounts reference:

```
GET    https://api.zoom.us/v2/roles/{roleId}/members
POST   https://api.zoom.us/v2/roles/{roleId}/members
DELETE https://api.zoom.us/v2/roles/{roleId}/members/{memberId}
```

`GET` lists the members in a role (operation ID `roleMembers`), which serves the manager. `POST` assigns a role (`AddRoleMembers`). `DELETE` unassigns a role (`roleMemberDelete`), and it is the only one of the three whose path also takes a `{memberId}`. Nadia checks the API Hub page of each operation for its exact scopes.